# Reference `SessionStore` adapters in the Claude Agent SDK for TypeScript

In the Claude Agent SDK for TypeScript, a `SessionStore` is an object that keeps session transcripts in a backend such as a database or an object store. The repository anthropics/claude-agent-sdk-typescript contains three reference implementations under `examples/session-stores/`, one each for S3, Redis and Postgres.

Their status determines how you obtain them. The adapters are not on npm and are not included in the published `@anthropic-ai/claude-agent-sdk` package. The repository's CI neither builds nor tests them, and they are not maintained as production code. Keeping them under `examples/` spares the SDK package from heavyweight optional dependencies. To adopt one, you copy its directory into your project, install the backend client, and hand the store to the SDK through `query({ options: { sessionStore } })`. Inside each directory, the adapter itself is `src/{Backend}SessionStore.ts`.

| Adapter | Client library | Unit tests | Variables that enable live tests |
| --- | --- | --- | --- |
| S3 | `@aws-sdk/client-s3` | in-process mock | `SESSION_STORE_S3_*` |
| Redis | `ioredis` | in-process mock | `SESSION_STORE_REDIS_URL` |
| Postgres | `pg` | constructor only | `SESSION_STORE_POSTGRES_URL` |

All three adapters pass a shared behavioral conformance suite of 14 contracts, located at `examples/session-stores/shared/conformance.ts`. The same suite validates an adapter that you copied or wrote from scratch. It runs under bun:test, Vitest, Jest or node:test, because you pass in your runner's `test` function. A passing run proves correctness, not resilience, so an adapter still has to be load-tested at the throughput you expect.